A game designer sketching a route from bare hands to diamonds for the Agent Battle workshop wants to know which moves the Minecraft bot can actually make, so that her plan does not depend on one it lacks.

The bot server in anthropics/cwc-workshops accepts eight actions through `POST /action`, with these arguments, where `?` marks an optional one:

| Action | Args |
|---|---|
| `mine_block` | `{name, max?}` |
| `craft_item` | `{name, count?}` |
| `smelt` | `{input, fuel, count?}` |
| `go_near` | `{block_name?, entity_name?, pos?}` |
| `place_block` | `{name, against?}` |
| `equip` | `{name, destination?}` |
| `drop` | `{name, count?}` |
| `chat` | `{text}` |

She sends each one as a name plus arguments. Mining three oak logs, for example, uses the body `{"name":"mine_block","args":{"name":"oak_log","max":3}}`. Note that `smelt` needs both an input and a fuel.